**Q: What was the Code with Claude session about running Claude on AWS supposed to cover? I'm new to this and only know the title.**

The session "AI with Claude on AWS: From Code to Orchestration" was described as a 45-minute session with three activities. First, participants would set up Claude Code in Amazon Bedrock. Second, they would teach Claude Code their team's conventions using CLAUDE.md. Third, they would take their everyday workflows and turn them into reusable agent skills. The description put it this way: "In 45 minutes you'll stand up Claude Code in Amazon Bedrock, teach it your team's conventions with CLAUDE.md, and turn your everyday workflows into reusable agent skills." The Code with Claude page for the session also offered a recording to watch.